A doctoral student named Tomasz is tired of switching among a training script, a data notebook, an evaluation harness and a browser just to get one paper out. He asks whether the whole cycle can happen where he already writes code. According to its marketplace listing, the Hugging Face Skills plugin lets him do it all without leaving Claude Code. The listing says users can train and fine-tune language models using TRL with cloud GPU infrastructure, create and manage datasets with SQL-based querying, run model evaluations, track experiments, and publish research papers. Those five activities match the stages of his project, from preparing data through to publication. In practice Tomasz would install the plugin, authenticate with the HF_TOKEN from his Hugging Face account, and ask for each step in ordinary language, for example "Query this Hugging Face dataset with SQL".